**What should my filename sanitizer strip before upload?**

*Users type their own titles, like `Q3 "final"?.pdf`, and I pass those along as names to Claude's Files API.*

That example fails with a 400 error because of the quotes and the question mark. A valid name is 1–255 characters long and contains none of `<`, `>`, `:`, `"`, `|`, `?`, `*`, `\` or `/`, nor any Unicode character from 0 to 31. A Python helper:

```python
FORBIDDEN = set('<>:"|?*\\/')

def clean_name(name):
    cleaned = "".join(
        "_" if ch in FORBIDDEN or ord(ch) <= 31 else ch for ch in name
    )
    return cleaned[:255] or "file"
```

Truncating can cut off the extension, so adjust that step if you need it kept. Settle the name before uploading, because files can't be renamed afterwards.